Linked billing (beta) in Cosmos by Harness is the arrangement in which a customer links a Claude Platform organization that Anthropic bills directly, and Anthropic bills the Claude usage in the product. The customer has two ways to pay for that usage: an existing Anthropic commitment or pay as you go. Two limits apply. Some credits can't be used, and any subscription that Cosmos by Harness charges is billed separately.